Late on a Friday, the maintainer of a fantasy-sports commentary app finds the team's Console Admin API key pasted into a public code snippet. She deletes the key and considers the incident closed.

Whether it is closed depends on one Claude Console setting. If **Allow API keys to perform sensitive actions** was on, whoever held that key could have used the Admin API's `POST /v1/organizations/invites` request to invite themselves as an admin. Deleting the key wouldn't remove that person from the organization.

She should look at the setting on the Security page (platform.claude.com/settings/security) and, if it was on, check who now has admin access. By default, no type of API key can send invites or other sensitive actions; they call for a short-lived access token with the `org:admin` scope. The setting belongs off once nothing needs it.